# Phone Verification in Claude Account Creation

Creating a Claude account includes a step called phone verification, in which a person proves that they have access to a particular phone number. The step comes up when the account is first created, and it applies to every new user. No option exists to skip it, so anyone who wants to create and use a Claude account needs a phone number that can receive a verification code by text message.

## How the step works

The person enters a phone number from a supported location, meaning one of the locations where Claude is available. A text message then arrives at that number with a verification code, which is six digits long. The person types those digits into the box on the verification screen and clicks "Verify code." Entering the code correctly confirms that the person has access to the number they gave. That click finishes both the verification and the creation of the account, and from that point the person can start chatting with Claude.

## Why the step exists

Anthropic asks for a verified number because it helps prevent spam and abuse. The number's role is limited to that check: it is used for account verification only and for no other purpose.

## Points to remember

- The code is delivered by text message and has six digits.
- The button that completes sign-up is labeled "Verify code."
- The number must come from a supported location and be able to receive texts.
- All new Claude users go through the step, without exception.